Editors at a travel-guide publisher on Claude Enterprise upload draft itineraries into shared workspaces each season. A developer is building a tool that first copies last season's uploads into the house style library and then removes the outdated ones. The access request form asks which permissions the tool needs.

The tool calls the Compliance API with a Compliance Access Key, created in claude.ai, and it needs two scopes:

| Step | Scope |
| --- | --- |
| Copy | `read:compliance_user_data` |
| Remove | `delete:compliance_user_data` |

The read scope covers chats, files, projects, project attachments, sessions, users and group members. The delete scope is added because this integration performs deletes; a copy-only version would leave it off. The primary owner or an organization owner creates the key. A Console Admin API key can't stand in, since these endpoints return a 403 for it.